**"Shouldn't I pin Claude to one geography for reliability?"**

*Asked by an ops engineer with a firm opinion:* My instinct says a fixed geography is the dependable choice on Amazon Bedrock, and that letting traffic roam invites outages. Why does Anthropic point people at global endpoints?

**Answer:** On Bedrock the reasoning runs the other way. A global endpoint sends each Claude request to a region that has capacity available at that moment, and this dynamic routing is what gives it maximum availability and uptime. It also carries no pricing premium. For those reasons, global endpoints are the option Anthropic recommends.

One condition comes with the recommendation. Since the serving region is chosen dynamically, global endpoints work best for applications whose data residency is flexible. Guaranteed routing through specific geographic regions comes from regional endpoints instead.